Kenji leads a three-person operations team at a furniture workshop. He is tempted to have an AI assistant build their inventory app, but his teammates don't use the chat, and he fears they won't be able to change anything later without going back through him.

According to the Softr listing in the Claude marketplace, everything Claude makes through the Softr connector appears in Softr Studio exactly like work done by hand. Softr Studio is where the user and their team keep editing in Softr's visual builder. The listing says "nothing is locked into the chat." So once Claude has built the inventory app, Kenji's teammates can open it in Softr Studio and keep editing it in the visual builder as they would anything they made themselves.